**Q: Claude Design: shortcuts for duplicate, delete, undo, redo?**

Select an artboard or a layer first. Then:

- **Duplicate:** Cmd+D on Mac, Ctrl+D on Windows
- **Delete:** Delete or Backspace on either platform
- **Undo:** Cmd+Z on Mac, Ctrl+Z on Windows
- **Redo:** Cmd+Shift+Z on Mac, Ctrl+Shift+Z on Windows

After a duplicate, delete, or undo, the editor sends screen readers a short confirmation.

Be careful in the properties panel's list of layers. There, Delete and Backspace remove whatever is selected on the canvas, which might not be the row you moved to, so press Return (Enter on Windows) on the row first.